**Q: We want to try fast mode on Claude Opus 5.5. A teammate says we have to apply for the research preview and add a beta header. Where do we apply?**

Your teammate's information is out of date. Fast mode for Claude Opus 5.5 left research preview on October 15, 2026, so there's no access request to file. The `fast-mode-2026-02-01` beta header is also no longer required on Claude Opus 5.5 requests. If some of your code already sends it, those requests keep working.

Claude Opus 5.5 now comes with a default fast mode rate limit in the Start, Build, and Scale usage tiers. All of this is specific to Claude Opus 5.5: on Claude Opus 5 and Claude Opus 4.8, fast mode is still a research preview.